Mireille runs infrastructure for a logistics firm and has been keeping a hand-built list of the jobs tied to one of her agent environments. She wants to look those jobs up and change them from Python instead.

The Anthropic Python SDK covers this with the beta resource `client.beta.environments.work`, the work queue of an environment. Its eight methods are `retrieve`, `update`, `list`, `ack`, `heartbeat`, `poll`, `stats` and `stop`, and every one sits under `/v1/environments/{environment_id}/work`.

```python
page = client.beta.environments.work.list(environment_id, **params)
item = client.beta.environments.work.retrieve(work_id, environment_id=environment_id)
item = client.beta.environments.work.update(work_id, environment_id=environment_id, **params)
```

Here `client` is the SDK client and `params` holds the request parameters. `list` gives back a `SyncPageCursor[BetaSelfHostedWork]`. `retrieve` sends GET to `/v1/environments/{environment_id}/work/{work_id}`, `update` sends POST to that same path, and both return one `BetaSelfHostedWork`.